Priya runs infrastructure for a logistics company whose agents keep memories on Amazon Bedrock. She describes everything else in Terraform and wants to read details of an existing container of agent memories from her configuration as well.

The Anthropic Terraform provider (GitHub repository `anthropics/terraform-provider-anthropic`) includes a data source for this, `anthropic_beta_bedrock_memory_store`. It retrieves a `memory_store` on Amazon Bedrock, which is a named container for agent memories. A memory store is attached to a session via `resources[]`.

```hcl
data "anthropic_beta_bedrock_memory_store" "routes" {
  memory_store_id = "memstore_..."
}
```

The provider is in public beta. As development continues, there may be breaking changes that require Priya to update her configuration.